One-on-one interviews, full focus groups and surveys sent to entire segments can all be carried out directly inside Claude when the participants are digital twins, meaning models of real users built from a company's own data. The connector that brings these three research formats into Claude is august, listed in the Claude plugin marketplace as august Digital Twins.